Two features of a recruiting agency's internal dashboard began returning errors from the Claude API on the same day. The job-ad writer called `claude-3-7-sonnet-20250219`, and the message tagger called `claude-3-5-haiku-20241022`. Nothing in the code had changed.

The cause was a pair of retirements on February 19, 2026. Claude Sonnet 3.7 was retired so that all requests to it returned an error. Claude Haiku 3.5 was retired on the Claude API, where requests returned an error, but it remained available on Amazon Bedrock and Google Cloud.

Anthropic recommended upgrading from Claude Sonnet 3.7 to Claude Sonnet 4.6, and from Claude Haiku 3.5 to Claude Haiku 4.5. For the dashboard, the fix was to move the job-ad writer to Claude Sonnet 4.6 and the tagger to Claude Haiku 4.5. Researchers had a separate route and could request ongoing access through the External Researcher Access Program.